Seeing `null` or an array where you expected your object, after asking Claude for structured outputs in PHP, means the Claude PHP SDK could not parse the JSON reply into your schema class. Both values are the failure results of `$message->parsedOutput()`. A test for `null` alone would let the error array through, whereas one `instanceof` test against the class screens out both cases.

```php
// ContactInfo is the schema class used in the request
$result = $message->parsedOutput();
if ($result instanceof ContactInfo) {
    echo $result->plan_interest;
} else {
    var_dump($result); // null or an error array
}
```